Wen has `claude_desktop_config.json` open in an editor and wants the 3D globe demo to appear in Claude Desktop, but he doesn't know what to type. The demo is the Map example, one of the sample servers for MCP Apps, which are interactive UI that an MCP server renders inside a Claude conversation.

This entry adds it:

```json
{
  "mcpServers": {
    "map": {
      "command": "npx",
      "args": ["-y", "@modelcontextprotocol/server-map", "--stdio"]
    }
  }
}
```

Wen saves the file and restarts the desktop app to connect the server. The other examples follow the same pattern with their own key and package: `customer-segmentation` uses `@modelcontextprotocol/server-customer-segmentation`, `shadertoy` uses `@modelcontextprotocol/server-shadertoy`, and `sheet-music` uses `@modelcontextprotocol/server-sheet-music`. These entries fetch the latest published version each time, so he pins a version on any entry that he keeps beyond a trial.